Writing his own client without an SDK, Mateo keeps a growing set of every request number he has ever sent, so that none is repeated within a session. With sessions removed from the protocol, he is unsure when that set may be cleared.

SEP-2567 (created 2026-03-11, status Final) re-scopes this Model Context Protocol (MCP) rule. A JSON-RPC request `id` lets the sender match a response to its request, and the receiver only echoes it. Under the new wording, a sender MUST NOT issue a request whose `id` matches another request it has sent and not yet received a response for. Mateo only has to avoid clashes with outstanding requests. He can copy the MCP TypeScript and Python SDKs, which already comply through a monotonically increasing counter per client object. The rule is transport-agnostic and remains an MCP-level constraint, since JSON-RPC 2.0 itself imposes no uniqueness requirement.